**`OfText` on `BetaSystemMessageParamContentUnion` (Claude API, Go SDK v2)**

`OfText` is the field of `BetaSystemMessageParamContentUnion` that carries a text block, given as a pointer to a `BetaTextBlockParam`:

```go
anthropic.BetaSystemMessageParamContentUnion{OfText: &anthropic.BetaTextBlockParam{Text: "Be brief."}}
```

The union is the element type of `BetaSystemMessageParam.Content` and covers `text`, `tool_addition`, and `tool_removal` blocks. In v2, `NewBetaSystemMessage` expects blocks of this type, so the literal above stands where v1 code passed `anthropic.NewBetaTextBlock("Be brief.")`.